An energy utility's operations team deploys its maintenance-ticket integration through Argo CD. The team heard that the vendor's artifacts are signed and assumes that a successful sync means the signatures were accepted.

For the MCP tunnel stack in Claude Enterprise, a successful sync says nothing about signatures. Anthropic's release workflow signs the Helm chart and both images, `tunnel-gateway` and `tunnel-client`, but Helm, Argo CD, and Docker don't check those signatures.

The team has to run the check itself with cosign 3 or later, the signature verification tool. It runs `cosign verify` for the signature and `cosign verify-attestation --type slsaprovenance1` for the provenance, on each of the three artifacts. The check belongs before each install and before each upgrade. The team deploys by digest only when the chart and both images all pass.